**Q: My test identity provider runs on `http://localhost:8081`, and the Claude apps gateway rejects it as the issuer. I assume the gateway only takes HTTPS?**

The scheme isn't the cause. The Claude apps gateway accepts an `http://` value for `oidc.issuer` in `gateway.yaml`, although you should use HTTPS in production. What blocks you is the address: `localhost` is loopback, and the gateway's SSRF (server-side request forgery) guard rejects a loopback issuer.

To allow one, set `CLAUDE_GATEWAY_ALLOW_LOOPBACK=1`. That setting is an environment variable for the gateway process and not a key in the YAML file:

```bash
CLAUDE_GATEWAY_ALLOW_LOOPBACK=1 claude gateway --config /path/to/gateway.yaml
```

With the variable unset, an issuer such as `http://localhost:8081` stays rejected.